Everyone, a group, or a single person: these are the three audiences that the owner of a member-owned plugin can appear to have shared with in a Claude Enterprise organization. The Plugins API labels them `organization`, `rbac_group` and `organization_member` inside each share's `target`, with a person identified by a `user_id` such as `user_01WCz9BvGLdMYRUMmcAxMWvW`. A report that cares only about person-to-person sharing can skip the other two kinds. With a key holding `read:plugins`, it narrows `GET /v1/organizations/plugins/{plugin_id}/shares` using the filter named `target_type`.